A ferry operator's agent updates sailing times in a desktop program over VNC. The developer added her own constructor and shutdown code, which disconnects the VNC client first. She worries that an action could still be running at that moment.

Order matters in a Python subclass of `BetaAbstractComputerToolset20260801`, the beta computer toolset class in the Claude Python SDK. The `close()` override calls `super().close()` first, so that no call is still using the desktop when the connection closes. The constructor forwards toolset options such as `confirm` and `configs` to the base class with `super().__init__(**options)`.

```python
class FerryDesktop(BetaAbstractComputerToolset20260801):
    def __init__(self, display, **options):
        super().__init__(**options)
        self.display = display

    def close(self) -> None:
        super().close()
        self.display.close()
```

`display` is her wrapper around the VNC client, and it closes last.